`notifications/cancelled` is what a Model Context Protocol (MCP) client sends on the stdio transport to end a subscription, under specification version 2026-07-28. A subscription is the long-lived notification stream opened by `subscriptions/listen`, and the cancellation message references the ID of that `subscriptions/listen` request. The method depends on the transport: on HTTP, the client cancels by closing the SSE stream that carries the subscription.